**A customer relinked, status says `connected`, and their stored access token still gets refused by the Claude API. Shouldn't the token work again since it's the same customer?**

It won't. In linked billing under the Claude Platform OAuth beta, an access token works only for the connection that issued it. A connection is the record tying the customer's Claude organization to one of your user profiles. Once that connection ends, a request with its token can get either 403 `user_profile_billing_not_authorized` or `401 authentication_error`. This remains true after the customer links again, even though the status now reads `connected`.

Replace the stored token with the access token from the new connection, and send the request with that one.